Adaptive (Adaptive.ai) is an AI tool for consumers to create end-to-end apps. It appeared as a customer spotlight in Anthropic's May 7, 2025 web search announcement, where co-founder Dennis Xu said: "Anthropic's web search delivers consistently thorough results that have outperformed other tools we've tested." Xu also praised the depth and accuracy of Claude's responses and its ability to function as a research agent.